A real-estate listings site compares three models side by side from one cloud account. Claude Opus 5.5 and Claude Sonnet 5.6 write their property descriptions, while the identical prompt sent to Claude Opus 5.6 fails with a 400: "In order to access this model, your organization or workspace must have data retention enabled."

The difference is a data-retention requirement. Claude Opus 5.6 returns this 400 when retention is set to zero data retention (ZDR) or below the required 30 days, unless Anthropic has authorized the organization to use this model with ZDR. Claude Opus 5.5 and Claude Sonnet 5.6 have no such requirement, so their requests go through.

Editing the prompt will not clear the error. The developer checks the retention configuration instead; on a cloud platform, 30-day retention may need turning on.